**Dictating to Claude Code by voice**

Speaking instead of typing is possible in Claude Code through voice dictation, as long as you have a Claude.ai account. You can flip dictation on or off with a toggle, or turn it on in one particular mode. The command for this is `/voice`, written in full as `/voice [hold|tap|off]`, where the optional argument is one of those three words.